Giving Claude control of a computer or a browser through the Claude API means leaving one property out. The computer use entry (`computer_toolset_20260801`) and the browser use entry (`browser_toolset_20260801`) must be sent without `strict: true`, since the API rejects a request that sets it on either of them. That property is the switch for strict tool use, the feature that makes tool inputs follow a tool's JSON Schema, and these two toolset entries don't accept it.